**We run on Amazon EKS and never touched the egress mode. What can an agent's `curl` reach?**

With the `cma-sandboxes` Helm chart for self-hosted Claude Managed Agents (beta), the default network policies let each sandbox reach the public IPv4 internet. Three things are blocked: private address ranges, the cloud metadata server, and every address listed in `egress.clusterCIDRs`. Use that setting for your other addresses that sandboxes must not reach:

```yaml
egress:
  clusterCIDRs:
    - 203.0.113.10/32     # your cluster's Kubernetes API endpoint
```

On EKS there is no other mode to choose. The default is the only one on clusters other than GKE, and also on GKE clusters without Dataplane V2. Note too that the network policies don't cover ports on which the cluster's own nodes listen.